**When Claude chats may be kept for up to 5 years for training**

Up to 5 years, in de-identified form, is how long Anthropic may hold chats or coding sessions in its model training pipelines when a Claude Free, Pro or Max user has allowed their use for improving Claude. Timing decides which chats fall under that period. A chat started or resumed after permission was given is covered, whereas an earlier chat that is never resumed is not. The permission itself is the model training setting, named Model Improvement.